**Q: Is there an account-level switch for "customer pays" in Claude's Linked billing, or how is the payer picked?**

The payer is picked on each request. With Linked billing (a Claude Platform OAuth beta), two Claude API calls for the same linked customer can have different payers: one charged to the customer's Claude organization, the next charged to you. Setting `bill_to` to `"user_profile"` in `billing_policy` charges the customer. Omitting `billing_policy`, or setting `bill_to` to `"self"`, means you pay. Any request that sends `billing_policy` needs the `user-profiles-billing-2026-10-01` beta header.

One exception applies. If Anthropic has limited your organization to billing customers, you must bill the customer, and the Claude API refuses requests that you try to pay for with `linked_billing_required`.